The Rome2Rio plugin in the Claude marketplace provides two tools, which its listing names `get-routes` and `get-schedules`. They appear under the listing's "Tools" heading in that order. Rome2Rio is presented on the same page as a plugin that helps users figure out how to get anywhere in the world, with door-to-door route options and, when available, schedules.